**Is there one price per token for Claude, or does it depend on what the token is?**

It depends on whether the token goes in or comes out. A token is a piece of the text that models process, and each Claude model has two separate rates: one for input tokens and one for output tokens. Both are quoted per million tokens. As listed in August 2026, for example, Claude Sonnet 5 cost $2 per million input tokens and $10 per million output tokens, so a single blended price would give you the wrong total. Treat those numbers as dated. Claude's pricing page has the rates that apply today, so look them up there before you work out what a call costs.